Meridian AI is a plugin listed in the Claude marketplace. Its listing sums up the purpose in one line: "Query your deals, companies, documents, and more." With the plugin, a user can ask about Meridian data from inside Claude, and the tools behind those queries include search_deals, search_companies and search_documents. The listing offers an "Add to Claude" button.